An architecture firm runs a small drawing-review portal for its own staff. The in-house developer plans to maintain a spreadsheet of permitted colleagues, having noticed that Claude account login never asks anyone to choose an organization and concluding that it can't keep outsiders away.

Those are two separate things. In signing in with Claude, a request with only sign-in scopes (`openid`, `email`, `profile`, `offline_access`) and no `connection_type` needs no organization, which is why the approval page shows no such choice. The app's **Who can link** setting works apart from that and can still limit sign-in to members of your organization.

The developer can leave the request as it is, with `scope` set to `openid email` for instance, and apply the restriction through **Who can link**. Signing in with Claude is prerelease software and might not be suitable for production use.